Unexpected or low-quality output from Claude Code generally traces back to a contradiction somewhere in the prompt, in the experience of one startup CTO. His remedy was to choose carefully what a system prompt contains and when a new conversation should begin, warning, "If there's any contradictions in your prompt, you're going to receive lower quality output." The advice on deliberate context management was given in November 2025 by Ambral's Jack Stettner.